**Every Monday I re-explain to Claude what we mean by "activated" before it can write our metrics narrative. How do I stop repeating myself?**

Create a project from your working folder in Claude Cowork. The working folder is the folder on your machine where you keep the CSV exports and changelog, and where Claude writes the narrative and chart images. Once it is a project, your metric definitions, instructions, and memory stay attached, so a definition like your meaning of "activated" carries over from one week to the next. This step is recommended for people who write the narrative every week, which is your situation.